`allowedProviders` is a managed setting that Claude Code 2.1.285 added. It limits which API providers a machine may use. The providers it covers are the Anthropic API, a custom endpoint, Bedrock, Mantle, Vertex AI, Foundry, Claude Platform on AWS, and a Cloud gateway.